**Searching a large corpus of embeddings**

Retrieving the closest matches from a large corpus means finding the K nearest embedding vectors, where an embedding is a text represented as a vector of floating point numbers. For a small set of six documents, the Claude Cookbooks Voyage AI embeddings guide (`third_party/VoyageAI/how_to_create_embeddings.md`) compares vectors directly with NumPy. Once the corpus is large, its advice is different: rely on the capabilities that most vector databases already have built in.